**Our platform team bakes extra tools into the sandbox image we use with self-hosted Claude Managed Agents. The egress gateway is purely a network thing, so the image can stay as is, correct?**

Check how the image starts its worker first. The egress gateway (`cma-egress`) is a proxy between the sandboxes and the internet, but turning it on also places a requirement on a sandbox image that you built yourself: the image must start the worker through `cma-with-egress`. If your image launches the worker some other way, change it to go through `cma-with-egress` as part of enabling the gateway. The gateway is off by default, and the requirement applies once it is on.